**Our post-maintenance checklist has the line "revoke the API token the tunnel setup container used." I can't find such a token anywhere. What am I missing?**

Nothing is missing, and that line can come off the checklist. In a Docker Compose deployment of MCP tunnels for Claude Platform (research preview) with programmatic access, the setup component authenticates with Workload Identity Federation. After `docker compose run --rm setup` finishes, no API token exists for you to revoke. Workload Identity Federation tokens are short-lived, 1 hour by default, and they expire automatically. The tunnel token held in `TUNNEL_TOKEN` is a different credential, and it is the one that a rotation replaces.